# Worked example: placing three requests in Claude Tag

Priya's team uses Claude Tag, in which Claude is a member of the workspace much as any teammate is. She has three things to ask Claude. For each one she considers where she would take it if Claude were a person, starting from who the work serves.

**Request 1: tidy up her own rough to-do list.** Nobody else has a use for it, and she would handle it with a coworker by direct message. She sends Claude a DM.

**Request 2: draft an agenda for the offsite planning committee.** The agenda concerns only the committee's members, who have a private channel of their own. Work meant solely for a particular group belongs in that group's private channel, so she asks there.

**Request 3: summarize how the team hands off support tickets.** Any member of the team might use this summary. She posts the request in the public support channel, since that is where this work takes place.

The third request continues after Priya steps away. Marco spots the thread and adds a handoff step she had not known about. Dana points out that one team name is wrong. Later Marco picks up the task while Priya is still out. Claude reads each of these replies. Colleagues can add context, correct details and carry a task forward in this way because they can see the thread, which a DM would not have allowed.